Nadia, a sales analyst, hears that IT just published a new forecasting skill. She opens a new session in Claude Desktop on 3P, types `/`, and doesn't see it.

The skill arrives through a plugin marketplace, her company's catalog of plugins, and the timing depends on its setup. A pinned marketplace, fixed to one version, syncs when the device receives the new pin. An unpinned one syncs at launch, about every 10 minutes, and when a user opens a new session, **Plugins**, or **Settings**.

Her company's marketplace is unpinned and uses `userGit` credentials. With `userGit` or `credentialHelper`, Claude Desktop checks at most once every five minutes when a user opens or returns to a new session, or opens Plugins or Settings. A new skill can then be missing from the `/` list until the user sends the first message.